**Worked example: tracing a workspace's Claude Tag instructions**

An administrator wants to know which settings levels stand behind the `instructions` and `model` of one Slack workspace. The workspace was connected through the organization's Slack Enterprise Grid. The Claude API's beta endpoint Get Slack Workspace covers this case, because the `BetaClaudeTagSlackWorkspace` object that it returns represents a workspace the organization has connected either itself or through its Grid. The object holds the settings that the workspace stores or, with the `include_inherited` query parameter, the settings that apply in it.

With the workspace's identifier in `ID`, she runs:

```bash
curl https://api.anthropic.com/v1/organizations/claude_tag/slack_workspaces/$ID \
    -H 'anthropic-version: 2026-10-21' \
    -H 'anthropic-beta: experimental-claude-tag-2026-10-21' \
    -H "Authorization: Bearer $ANTHROPIC_API_KEY"
```

Before reading settings, she checks the status. A 403 would send her to `error.details.error_code`, where this endpoint can report `api_key_scope_missing`, `claude_tag_writes_not_enabled`, `compliance_configuration_restricted` or `organization_level_scoped_api_key_required`. The general HTTP errors that any method can return are possible too.

After a 200, she looks at `sources`, which has one member per setting. The example response, whose values are placeholders, shows two shapes:

```json
"instructions": [
  {
    "slack_channel_id": "slack_channel_id",
    "type": "slack_channel"
  }
],
"model": {
  "slack_channel_id": "slack_channel_id",
  "type": "slack_channel"
}
```

For `model` she reads a single object: its `type`, here `"slack_channel"`, and the accompanying `slack_channel_id`. For `instructions` she goes through an array and reads the same fields on each entry.